Field technicians ask an elevator-maintenance app questions all day, and each prompt begins with the same service manual, kept stored so it can be reread cheaply. Those rereads total 50 million tokens a month on Claude Sonnet 5. The developer asks whether a newer Sonnet would change the rates.

Only one rate moves. Claude Sonnet 5.6, Claude Sonnet 5.5 and Claude Sonnet 5 all charge $2 per million tokens (MTok) for base input and $10 / MTok for output. Writing the manual to the prompt cache costs $2.50 / MTok for the 5-minute cache or $4 / MTok for the 1-hour cache on all three.

Reading it back is billed as cache hits and refreshes: $0.20 / MTok on Claude Sonnet 5, but $0.10 / MTok on Claude Sonnet 5.6 and Claude Sonnet 5.5. For 50 million tokens, that is $10 versus $5.